Hosting an MCP server for the Claude app takes four steps, in this order:

1. Add sign-in.
2. Accept requests over the network.
3. Deploy to a hosting service.
4. Enter the URL in the Claude app.

Sign-in comes first because, without it, anyone who has the URL can call the server's tools. Skip that step only when all the tools are safe for anyone to use.